Data Access and Admin Activity are the two audit log types of `claude.googleapis.com`, the Google Cloud service behind Claude Models on Google Cloud (Anthropic managed). Data Access is the default classification: a route has that type unless it is documented as having another. No exception is given for the Messages, Message batches, Models, Files or Skills routes, so all of them fall under Data Access.